**`stop_reason` on `session.thread_status_idle`**

`stop_reason` is a field of the `session.thread_status_idle` event in Claude Managed Agents (beta), and it indicates why the thread's agent stopped. The event itself means that the agent associated with the session thread is awaiting input. Two neighboring events play other roles: `session.thread_status_running` signals that a thread started activity, and `session.thread_created` reports a new thread along with its `session_thread_id` and `agent_name`.